# Decision Guide: Diagnosing Zoom Video SDK Cloud Recording on Windows

The Windows Video SDK cloud recording guide in the partner-built Zoom plugin (anthropics/knowledge-work-plugins) describes three common issues. Two call for a fix and one is normal behavior.

**What the calls return.** Recording is controlled through `IZoomVideoSDKRecordingHelper`. Five of its methods return a `ZoomVideoSDKErrors` value: `canStartRecording()`, `startCloudRecording()`, `stopCloudRecording()`, `pauseCloudRecording()` and `resumeCloudRecording()`. A sixth, `getCloudRecordingStatus()`, returns the current `RecordingStatus`.

**Does `canStartRecording()` return an error?** The guide names three causes. The user may not be the host or may lack recording permission. Cloud recording may not be enabled for the account. A recording may already be running. The guide's suggested fix is to check permissions and account settings.

**Does the recording fail to start?** Here the guide blames timing: the session has not been fully joined. The remedy is to hold the start call until the `onSessionJoin` delegate callback arrives. In this snippet, `recordingManager` points to the example's `RecordingManager` wrapper, whose `StartRecording()` checks `canStartRecording()` and then calls `startCloudRecording()`:

```cpp
void onSessionJoin() override {
    // Safe to start recording now
    recordingManager->StartRecording();
}
```

**Is the consent handler NULL?** The `onCloudRecordingStatus` callback includes a pointer to an `IZoomVideoSDKRecordingConsentHandler`, the object used to answer a recording consent request. A NULL pointer is not a fault. It indicates that consent is not required for that session, since not all sessions require it. The example tests the pointer with `if (handler)` before it calls `accept()` or `decline()`.